**How asset-comps ties findings to evidence**

Evidence for a finding in the asset-comps skill (anthropics/life-sciences on GitHub) consists of a link, a type and a word-for-word excerpt:

```json
"source_url": "[URL]",
"source_type": "[type]",
"quote": "[verbatim]"
```

Additional citations are listed in `other_sources`, where each one declares the field it backs through `supports`. When a record is licensed, `source_url` and `quote` give way to a separate rule, the `licensed` exception set out in `00-research-standards.md`.